**`input.command` in a text editor `tool_use` block**

`command`, found inside the `input` object of a `tool_use` block, selects the operation that Claude wants from the text editor tool in the Claude Messages API. It takes one of four values: `view`, `str_replace`, `create` or `insert`. The block's `name` stays `str_replace_based_edit_tool` for all four, and `path` accompanies every one.

```json
{
  "type": "tool_use",
  "id": "toolu_02B19r91rw91mr917835mr9",
  "name": "str_replace_based_edit_tool",
  "input": {"command": "view", "path": "src/"}
}
```